An embedded developer wrote her own script to change a startup setting on an M5Stack board, and now it restarts endlessly. The m5-onboard skill in Anthropic's cwc-makers plugin describes a cause that matches. Writes to NVS, the board's stored key-value settings, must use `set_str` rather than `set_blob`; this applies to the `boot_option` setter in `install_apps.py`. UIFlow's startup reads with `nvs.get_str()`, and ESP-IDF tags blob entries and string entries separately. A key stored as a blob returns `ESP_ERR_NVS_NOT_FOUND` to `get_str`, and the device boot-loops. If an earlier attempt wrote a blob, the skill says to remove the key first and then write the value with `set_str`:

```
nvs.erase_key(name)
```

The skill lists this among gotchas its scripts already handle and that should not be overridden.